**Get Chat Project Usage in the Claude API**

The Claude API has an endpoint named Get Chat Project Usage. It is documented on the reference page titled Chat, at https://platform.claude.com/docs/en/api/organization/analytics/apps/chat, and it is called with this HTTP method and path:

```
GET /v1/organizations/analytics/apps/chat/projects
```

The path runs from the general to the specific. After the version prefix `v1` come `organizations`, `analytics`, `apps` and `chat`, and the final segment, `projects`, names the unit that the endpoint reports on.

Three properties describe the response. The first is its granularity: activity is reported per project. The second is its time frame: a request concerns a given day. The third is its delivery: the endpoint uses cursor-based pagination. Pagination means that a long list of results is split into pages. In the cursor-based form, a marker called a cursor records a position in the list, and the caller uses that marker to continue from where the previous page ended.

Anthropic's reference states all three properties in one sentence: "Get per-project activity for a given day, with cursor-based pagination."